# The `sources` schema of the Claude Tag Slack workspace resource

The Anthropic Terraform provider, which is public beta software, manages an Anthropic organization and its Claude Managed Agents resources as code. One of its resources, `anthropic_beta_claude_tag_slack_workspace`, represents a Slack workspace that the organization has connected, either itself or through its Slack Enterprise Grid. The resource carries the settings the workspace stores or, with `include_inherited`, the settings that apply in it.

The resource also has a nested schema named `sources`, organized with one entry per setting. Among those entries are `sources.guest_policy`, `sources.instructions`, `sources.model` and `sources.reply_mode`. Every attribute listed beneath them is marked Read-Only in the reference documentation.

The entries repeat a single layout. Under `sources.instructions`, `sources.model` and `sources.reply_mode`, the same six read-only nested attributes appear:

1. `default`
2. `slack_channel`
3. `slack_default`
4. `slack_grid_channel`
5. `slack_parent_channel`
6. `slack_workspace`

Learning the list once is therefore enough to navigate all three entries. A path such as `sources.model.slack_workspace` has a counterpart at `sources.instructions.slack_workspace` and another at `sources.reply_mode.slack_workspace`.

The six attributes fall into two groups. Four of them refer to a particular channel, parent channel, grid channel or workspace, and these carry identifiers. The remaining two, `default` and `slack_default`, are different: under `sources.instructions` and `sources.model` their schemas list no nested attributes at all. The reference has headings for `sources.instructions.default`, `sources.instructions.slack_default`, `sources.model.default` and `sources.model.slack_default`, and each heading has no fields beneath it.